After a busy day, a lab technician named Odile has dozens of Slack messages mixing finished calibration work, plans for the next batch and an equipment problem, and she wants them organized before the team meeting. The `standup` command of the partner-built Slack plugin (in anthropics/knowledge-work-plugins) tells Claude to review the messages it finds and sort them into three standup themes.

"What I worked on" collects topics, projects or tasks the user discussed or contributed to, such as Odile's calibration discussion. "What I'm working on next" collects any mentions of upcoming work, plans or follow-ups, such as her note about the next batch. "Blockers" collects unanswered questions, issues raised and explicit mentions of being stuck, which is where the equipment problem belongs.